**Which models and platforms let me turn on fast mode for an agent in Claude Managed Agents?**

Fast mode, enabled with `speed: "fast"` in the agent's model config object, works on two models in Managed Agents (beta), with different platform coverage. Claude Opus 5.5 supports it on the Claude API and on Claude Models on Google Cloud (Anthropic managed). Claude Opus 5 supports it on the Claude API only. For Claude Opus 5.5, the Python value is:

```python
model = {"id": "claude-opus-5-5", "speed": "fast"}
```

If you run on Claude Models on Google Cloud (Anthropic managed), Claude Opus 5.5 is therefore the one to pick. This availability describes Managed Agents specifically, so check fast mode support separately for Messages API requests.